**I inherited a Kubernetes cluster with a Helm-installed Claude Enterprise MCP tunnel. What do I run to see whether it has connected, and what should the output look like?**

List the gateway pods, then search the tunnel client's log:

```bash
kubectl -n mcp-tunnel get pods -l app.kubernetes.io/component=gateway
kubectl -n mcp-tunnel logs -l app.kubernetes.io/component=gateway -c tunnel-client --prefix --tail=-1 |
  grep -E "relay authenticated|at capacity"
```

Look for three things. Every pod reports `2/2` in the `READY` column. The `relay authenticated` lines, which mean Anthropic accepted the connect token, name your routes. No line says `at capacity`. Replace `mcp-tunnel` if the install uses another name. These log lines don't prove a current connection or a correct domain and certificate, so test with a tool call when a server has a connector. Research preview tunnels need release 3.0.0 or later for this check.